Opting a project in to the beta Enterprise Frontier Safeguards (EFS) is normally part of using the Cyber Verification Program on Claude Models on Google Cloud (Google managed). An organization can skip that opt-in when it holds a data retention exemption, Anthropic's authorization for Claude Fable or Claude Mythos models under Legacy ZDR, and the exemption covers the program. Its Anthropic account team can say whether it does.